**Scribe webhook signatures: HMAC-SHA256 with a timestamp header, right?**

Right. Webhook verification for Zoom Scribe uses two headers, `x-zm-signature` and `x-zm-request-timestamp`, together with HMAC-SHA256 and a `sha256=` prefix. The Samples Validation reference in the Scribe skill of the Zoom plugin for Claude lists this scheme among the points that Zoom's official quickstart, the `zoom/scribe-quickstart` repository, confirms. A verifier on your server therefore has to work with both headers rather than the signature header alone, and it has to account for the `sha256=` prefix.